A developer at an engineering consultancy wants Claude Enterprise to reach the firm's internal document server and needs a starting file for the component that forwards requests. In an MCP tunnel on Docker Compose, that component is the proxy (`mcp-proxy`), and its reference config is `config/mcp-proxy.yaml`:

```yaml
listen_addr: ":8080"
log_level: info
shutdown_timeout: 30s
local_tunnel_client: true
tls:
  cert_file: /data/tls.crt
  key_file: /data/tls.key
routes:
  docs: http://docs-mcp.example.corp:8080
upstream:
  allowed_ips:
    - 10.0.0.0/8
```

With `local_tunnel_client: true`, the proxy refuses unknown keys in this file. The `tls` entries point to the server certificate and its key. The developer replaces `docs` with the firm's own route, a name mapped to an internal URL, and narrows `upstream.allowed_ips` to the ranges that cover the routed servers.